**Q: I thought Cmd+Y was always redo. In a Claude Docs table it seemed to run my last table change again. Is that a bug?**

That's intended. In Claude Docs, Cmd+Y (Ctrl+Y on Windows) has a table-specific meaning: inside a table, it repeats the last table action. More generally, Cmd+Y is one of two Redo shortcuts, and the other is Cmd+Shift+Z (Ctrl+Shift+Z on Windows). So the same keys appear under both Redo and the table repeat action, and being in a table is the condition for the repeat. The related basics are Cmd+Z (Ctrl+Z) for Undo and Cmd+A (Ctrl+A) for Select all.